Getting a Flutter user into a Zoom Video SDK session takes four steps, and only the first happens on the backend, where the session token is signed. The app then builds a `JoinSessionConfig` object and calls `joinSession`, after which the UI responds to callbacks for session and user events. This sequence is documented as the "Session Join Pattern" in the Zoom plugin for Claude, found in anthropics/knowledge-work-plugins under `partner-built/zoom-plugin`.